Four days after launching ads for her new tutoring service, Mei sees few enquiries and wonders whether to move the money into her older campaign.

Both moves are premature under the diagnostics reference of the ad-manager skill in Anthropic's Small Business plugin. A brand-new campaign needs at least 7 days before it is judged, because ad platforms need a learning period. Shifting budget between campaigns needs 30 days of both running.

When the data falls below these minimums, the reference tells Claude to say so instead of issuing a judgment. The model wording it gives is: "Two weeks and 9 leads is not enough to call this. Here's what it looks like so far, and what I'd want before changing anything." Applied to Mei, that means three parts: a plain statement that four days is too little, a description of the numbers so far, and what Claude would want before any change.